**I just finished creating our new Claude Console organization. How do I bring in my team and set up payment?**

As the person who signed up, you are the Primary Owner, and you can do both. To bring people in, use the Members page at platform.claude.com/settings/members, where you invite members and assign roles such as Admin, Billing and Developer. To add a payment method, go to the Billing page at platform.claude.com/settings/billing. Invite teammates to the Claude Console organization before trying to place them in a Workspace, since only organization members can be added to one.